**Why extraction with a tool ends after one response**

An application that uses a tool purely to extract structured data from Claude on Amazon Bedrock has nothing to send back after Claude's first reply. Suppose a server asks Claude to analyze a financial statement and call a financial analysis tool. The JSON that the server wants is already present in the reply, so the server keeps it and closes the conversation without a follow-up. The reply that carries this JSON is Claude's tool use message, the message in which Claude calls the tool.